An engineer at a construction-estimating vendor keeps a spare cloud project for customers who won't qualify for no-retention handling. She assumes that the retention option she set on that project in Google Cloud will hold it apart, and that she can reverse any mistake later.

Neither assumption is safe on Claude Models on Google Cloud (Google managed). There, zero data retention (ZDR) can cover every project linked to the company. That includes projects that the company or Anthropic links after the company accepts the Platform Zero Data Retention terms. ZDR might also reach models that those terms don't cover, and a project's data retention setting in Google Cloud might not stop it.

She can't undo ZDR on this platform, and her Anthropic account team might not be able to either. The safe route is a new project that the account team agrees to keep ZDR off, left unlinked until they confirm.